`no usable reply`, `call failed`, `session left out`, and `session not reviewed` mark the server log lines that name sessions a risk detection check didn't review on a self-hosted Claude Managed Agents server. You need the log for this, because the risk detection page gives only a count, for example **Last checked 6 of 9 sessions**. Sessions are left out when they're too large or when the check reached a limit. A gap that grows might mean the server lost access to the model.